Getting live media out of a Zoom meeting and building a meeting bot are separate jobs, and the Zoom plugin for Claude (in the partner-built folder of anthropics/knowledge-work-plugins) assigns a skill to each in its AI Integration guide. For bots, it points to `zoom-meeting-sdk`, specifying Linux. For real-time media access, the skill it names, and the one it treats as primary for AI work, is `rtms`.